`token_endpoint_auth_signing_alg_values_supported` names the signing algorithms accepted for client authentication at the token endpoint of signing in with Claude (beta). The list has twelve entries:

```
ES256, ES384, ES512
ML-DSA-44, ML-DSA-65, ML-DSA-87
PS256, PS384, PS512
RS256, RS384, RS512
```

A companion field in the same discovery document, `token_endpoint_auth_methods_supported`, gives the three authentication methods: `private_key_jwt`, `client_secret_post` and `none`.